Marketing copy for a recipe-costing app is about to promise that "if one AI says no, another one steps in." The backend does have fallback set up on the Claude API, so a request that a safety classifier refuses is sent to another model.

The promise overstates it in two cases. An answer that declines in ordinary text doesn't trigger fallback, so the user reads that written decline from the first model. A request with a schema, meaning one that uses structured outputs or strict tool use, can get a refusal with no fallback attempt.

The app's ingredient parser uses a schema, so it must check `stop_reason` for `refusal` on the final response even with fallback in place. On a refusal, it discards partial output and shows `stop_details.explanation`, or a message of its own when that field is `null`.